**Why am I getting no thinking from Claude Opus 4.8?**

*I left the `thinking` field out, expecting it to reason by default like the newer models.*

Claude Opus 4.8 keeps thinking off until you ask for it. So do Claude Opus 4.7, Opus 4.6 and Sonnet 4.6. To turn it on in a Messages API request, select adaptive thinking, which lets Claude determine whether and how much to think:

```json
{"thinking": {"type": "adaptive"}}
```

All four models accept that value, and all four accept `"disabled"` as well.

They split on `"enabled"`, the token-budget mode known as extended thinking. Claude Opus 4.8 and Opus 4.7 refuse it with a 400 error. Claude Opus 4.6 and Sonnet 4.6 continue to accept it, though it is deprecated there and `"adaptive"` is the value to use.